The `Request rejected (429)` error in Claude Code has a text portion after the `·` separator. If a proxy, load balancer, or gateway sitting between Claude Code and the API answers with an HTML 429 page of its own, that portion is the page's title, provided the page has one. `Too Many Requests` is an example. Before v2.1.281, Claude Code printed the page's entire markup in that position.